The host behind a comic-lettering tool is running short of room, though it isn't full yet. Most of the space belongs to working files from sessions that ended long ago.

Self-hosted Claude Managed Agents on Docker Compose includes a cleanup command for this case. It permanently deletes the volumes of sessions that are archived or past the idle limit, so preparation matters:

1. Copy needed files from finished sessions and from sessions past the idle limit.
2. Archive the finished sessions from your API client.
3. Export `COMPOSE_PROJECT_NAME` if the stack has a custom project name.
4. Run this in the directory that holds `docker-compose.yml`:

```bash
docker compose exec sandbox cma-clean-workspaces now
```

Pruning volumes is no substitute, because it can delete live sessions' files. A disk that is already full needs the full-disk recovery steps.